**Kind inference in `ant apply`**

`ant apply` (`ant` CLI 1.30.0 or later) assigns each file a kind, meaning the type of Claude API resource it describes, while walking a directory. It uses the first rule that matches:

1. A top-level `type` field in the file.
2. The directory the file is directly in: `agents/`, `environments/`, `memory_stores/`, `deployments/`, or `vaults/`.
3. A file name that starts with the kind, such as `environment_staging.md`.

Vaults are excluded from the third rule, and vault files need CLI version 1.34.0 or later.